Unintended edits are the risk when a replacement fits several places in one file. An application built on the Claude API's text editor tool (`str_replace_based_edit_tool`) avoids them by answering with an error that says how many locations matched and requests extra context for a unique match. This is how a `str_replace` call with multiple matches is handled: an error `tool_result` with `is_error` set to `true`.

```json
{
  "role": "user",
  "content": [
    {
      "type": "tool_result",
      "tool_use_id": "toolu_01A09q90qw90lq917835lq9",
      "content": "Error: Found 3 matches for replacement text. Please provide more context to make a unique match.",
      "is_error": true
    }
  ]
}
```